Coaches using a swim-meet results summarizer pick a spending limit from a slider, and the developer wants to catch bad values before they reach Claude Platform. The slider feeds a session budget in Claude Managed Agents (beta), where a valid $25 cap looks like this:

```json
{ "type": "limit", "max_list_cost": { "amount": "2500", "currency": "USD" } }
```

`amount` is a whole number of US cents written as a string. Four cases return a 400 error:

* a decimal amount such as `"25.00"`;
* an amount that is zero or negative;
* a `currency` other than `USD`;
* a cap at or below the list cost the session has already consumed.

For the last check, the slider's minimum should sit a cent or more above the session's `usage.list_cost`, since that reported figure is rounded and can be slightly below the exact cost.